Wanjiru's flight-briefing server pastes lookup output into an ordinary text message that begins "Here is what I found". Nothing links the output to the call the model requested.

Model Context Protocol sampling, in which servers request LLM generations through clients, has a dedicated block for this. Results go in a `role: "user"` message as `tool_result` blocks. The `toolUseId` matches the `id` of the corresponding `tool_use` block, the model's request, and `content` is an array:

```json
{
  "role": "user",
  "content": [
    {"type": "tool_result", "toolUseId": "call_abc123", "content": [{"type": "text", "text": "Weather in Paris: 18°C, partly cloudy"}]}
  ]
}
```

Such a message MUST contain only tool results, so her introductory sentence is removed. The client must have declared `sampling.tools`. Protocol version `2026-07-28` deprecates sampling: existing implementations SHOULD migrate to LLM provider APIs directly, and new ones SHOULD NOT adopt it.